Dots and `+` suffixes stay in place during email comparison for Sign in with Claude, a beta service. No stripping or trimming is allowed, so an account at `riverchen@example.com` doesn't match an `email` claim of `river.chen@example.com`. An account whose address differs from the ID token's claim isn't the user's match and must be left unchanged. Upserting on the address is ruled out, as is letting an authentication library link accounts by email, unless the approach follows every rule of Step 5, where the app creates or links the user's account.